Kenji once copied a sample server setup from a Claude Code plugin-building toolkit. A teammate's copy of the same sample now looks different, and Kenji wants to know whether something changed between releases.

The version history of the plugin-dev plugin lists two releases:

- **0.1.1** was the initial release, with seven skills and three validation agents.
- **0.1.2** changed two MCP (Model Context Protocol) reference examples so that they run a bundled server instead of an npm package.

If Kenji's sample launches an npm package and his teammate's runs a bundled server, the 0.1.2 change would account for the difference. That change to two reference examples is the only one listed for 0.1.2. The seven skills, including mcp-integration, date from the first release.